**Smallest hand-rolled tool loop in Python?**

*No helpers, only `client.messages.create` on the Claude Messages API. Show me.*

```python
def complete_tool_workflow(client, user_query, tools):
    messages = [{"role": "user", "content": user_query}]

    while True:
        response = client.messages.create(
            model="claude-opus-5-6",
            max_tokens=1024,
            messages=messages,
            tools=tools,
        )

        if response.stop_reason == "tool_use":
            tool_results = execute_tools(response.content)
            messages.append({"role": "assistant", "content": response.content})
            messages.append({"role": "user", "content": tool_results})
        else:
            return response
```

The history begins as a single user message. A `stop_reason` of `tool_use` means Claude is calling a tool, so your own `execute_tools` function runs it, and two messages are appended: the assistant's content, then the results. Any other stop reason returns the response.

Async tools aren't supported, since one could still be running when the function returns. Requests that enable Resumable Messages (beta) follow that feature's steps for `tool_use` instead.